**Measuring cells inside tumor regions of a slide**

Tumor, tumor core and tumor core stroma are the three region types that Claude can analyze on an H&E slide through the Owkin connector. When a researcher needs to know how dense a cell type is inside one of these regions, Owkin's Pathology Explorer agent answers with `density_{cell_type}_in_{region}`. The area that the region occupies in the slide comes from the companion feature `area_{region}`.